**Q: How does Claude tell which output belongs to which call when it requested several tools at once? I was going to merge everything into one big string.**

Keep the outputs separate and link each one by ID. In the Claude Messages API, every `tool_use` block (a request for a tool call) has its own `id`. For each of those blocks, build one `tool_result` block and set its `tool_use_id` to the `id` of the block that asked for it. Two requests mean two results.

The results do travel together, as a list that forms the content of a single user message. In Python, with `response` as Claude's reply, `messages` as the running history and `tool_results` as that list:

```python
messages.append({"role": "assistant", "content": response.content})
messages.append({"role": "user", "content": tool_results})
```

So one message carries the whole batch, while the IDs preserve the pairing.